An automated dependency update on a pottery marketplace's Java listing translator raised the main Claude library to `3.24.0` and left the Foundry library beside it on an older number. The reviewer wonders whether the two may drift apart.

They may not. Every cloud platform artifact of the Anthropic Java SDK is added beside `anthropic-java` at the same version. With the core library at `3.24.0`, whichever of these the project uses must also be at `3.24.0`:

- `anthropic-java-foundry`
- `anthropic-java-bedrock`
- `anthropic-java-vertex`
- `anthropic-java-aws`, for Claude Platform on AWS
- `anthropic-java-google-cloud` (beta), for Claude Models on Google Cloud (Anthropic managed)

For the translator, the fix is to set `anthropic-java-foundry` to `3.24.0` in the same change that sets the core line:

```groovy
implementation("com.anthropic:anthropic-java:3.24.0")
```